**I've written plenty of Rust against Anthropic's SDK, and I planned one helper that approves or rejects a spend limit increase request and returns the same type either way. Will that work as is?**

It won't, because the two results have different types. In the Anthropic Rust SDK, both decisions are made on `client.organization().spend_limits().increase_requests()`. `approve(IncreaseRequestApproveParams)` sends `POST /v1/organizations/spend_limit_increase_requests/{spend_limit_increase_request_id}/approve` and returns `IncreaseRequestApproveResponse`. Rejecting is called `deny`: `deny(IncreaseRequestDenyParams)` sends `POST` to the same request path ending in `/deny` and returns `SpendLimitIncreaseRequest`.

```rust
// approve_params: IncreaseRequestApproveParams
// returns IncreaseRequestApproveResponse
client.organization().spend_limits().increase_requests().approve(approve_params).await

// deny_params: IncreaseRequestDenyParams
// returns SpendLimitIncreaseRequest
client.organization().spend_limits().increase_requests().deny(deny_params).await
```

Your helper needs to handle the two awaited types separately.